A university librarian is writing a short guide for faculty and needs to say exactly what comes with the Claude plugin for searching scholarly research, so that professors know what they can ask for.

The OpenAlex plugin for Claude, which searches the OpenAlex index of scholarly research, includes three skills. The first, check-references, compares a reference list or citations with OpenAlex and flags entries that don't exist, don't match, or were retracted. Next is literature-search, which finds scholarly papers on a topic and reports them with the exact query behind them. The third, research-landscape, maps the leading authors, institutions, countries, journals and funders on a topic and shows how output has grown. Her guide can therefore have three headings, one for each of check-references, literature-search and research-landscape.